**Q: What does a Claude API response look like when the model wants tools run? I'm writing the branch that decides between "show the answer" and "go execute something".**

Branch on `stop_reason`. When Claude calls tools, the response has `stop_reason` set to `tool_use`. The requests themselves are content blocks of type `tool_use`.

Don't assume that there is only one. A single assistant turn can hold several `tool_use` blocks, because parallel tool use is the default on supported models such as `claude-sonnet-5-6`. With the Python SDK, where `response` is the return value of `client.messages.create`, collect them as a list:

```python
tool_uses = [block for block in response.content if block.type == "tool_use"]
```

Your execution branch then works through that list and produces one `tool_result` for each entry.